Before accepting your organization's Claude apps gateway in the Claude Code VS Code extension, confirm its identity. Have your administrator's published values at hand, and compare them with the gateway URL and with any certificate fingerprint that appears. A difference in just one of them means stopping: use **Cancel sign-in** and let your administrator know. When everything agrees, confirm the URL with **Sign in** and the fingerprint with **Yes, trust this gateway**. This chat panel flow needs the gateway URL set on your computer and Claude Code v2.1.316 or later.